# Worked example: tracing sign-in problems behind Claude Code's settings messages

Two developers at different companies hit authentication trouble while Claude Code fetches server-managed settings, the settings each company's administrator maintains on a server.

**Priya's session starts with a warning.** Her interactive session shows "Remote managed settings failed to load" with `authentication rejected (401)` in parentheses. That parenthesized text names the failure; other values include `network error` and `request timed out`. For a network cause she would test whether her machine can reach `api.anthropic.com`. Hers is an authentication cause, so she checks her sign-in with `/status`. For the full diagnostic she can use `/status` or run:

```bash
claude doctor
```

**Marco's session does not start.** His organization requires its settings to load first. The dialog reports `couldn't verify your sign-in with Anthropic yet`. The first response to that wording, and to `still loading`, is to let the dialog retry or to run the command again. Because the sign-in message keeps returning, he signs in again from his shell:

```bash
claude auth login
```

A month later Marco sees `Your Claude session has expired`. This time he skips retrying, since the sign-in stored on his machine is no longer valid and another attempt would not help. He selects **Sign in again** in the dialog, Claude Code closes, and he runs `claude auth login` in his shell. The command is available even while sessions are unable to start.